A sales-dashboard builder has Claude clean data and draw charts over several requests, all driven by a hand-written loop. The developer wants every step to work in the same sandbox.

Code execution on the Claude API runs in a container, an isolated sandbox on Anthropic's infrastructure. In a manual tool-use loop, once a response has a `container`, send the last `container.id` received as the `container` parameter on every later request. Containers come from code execution, including the web tools' dynamic filtering. The rule covers resumes after `stop_reason: "pause_turn"`, the value returned when the server-side sampling loop reaches its iteration limit. In Python, once a response has a container:

```python
container_id = response.container.id
messages.append({"role": "assistant", "content": response.content})
response = client.messages.create(
    model="claude-opus-5-6", max_tokens=16000, messages=messages, tools=tools,
    container=container_id,
)
```

When a newer response brings a `container`, store its ID as the latest.